Holding the admin role didn't get a parking-app developer through the door. He ran `ant auth login --profile admin --admin` to manage his Claude Console organization, and the sign-in was refused with the message `This organization doesn't allow signing in without an API key`.

The `--admin` flag adds `org:admin` to the scopes that a sign-in already requests. For this error, the fix is to rerun the commands with `--scope "org:admin"` where `--admin` was:

```bash
unset ANTHROPIC_API_KEY

ant auth login --profile admin --scope "org:admin"
export ANTHROPIC_AUTH_TOKEN=$(ant auth print-credentials \
  --profile admin --access-token)
```

The token he gets this way can manage the organization, which is what he came for. It can't call Claude, so it won't serve for sending test messages from his app. If he later has to sign in again, he repeats this same `--scope` form of the command.